**Q: I'm tired of moving cache markers around as my Claude chat history gets longer. Is there a lazier option?**

Automatic caching is what you want. It is a form of Claude prompt caching, the feature that reuses a cached prompt prefix from a recent request to cut processing time and cost. You set one top-level `cache_control` field on the request. The cache breakpoint, which marks where the cached prefix ends, is placed on the last cacheable block and moves forward as the conversation grows, so you no longer reposition it each turn. The alternative is explicit cache breakpoints, where `cache_control` goes on individual content blocks to choose exactly what is cached.